**When to delete `~/.claude/daemon.lock` after checking a process ID**

Sometimes Claude Code's stop command leaves a process untouched because it can't confirm that the process is the supervisor for background sessions. You then have to identify the owner of that process ID yourself, ending it only when it's your own supervisor and never when it's another program. Removing `~/.claude/daemon.lock` comes next, followed by `claude agents` to open agent view (research preview) with a new supervisor. On all platforms, `claude daemon stop` signals this case with `could not be verified as the daemon, so it was not signalled`.